**I came across a plugin called Melso while browsing Claude's marketplace. Who makes it, and what is it actually for?**

Melso is a plugin listed in the Claude marketplace, and its maker is also named Melso. The listing carries the "Anthropic verified" label. According to the listing, the plugin is for working with your company's financial records inside Melso, and it names four areas: expenses, income, taxes and Gestiones, a term the listing capitalizes and leaves untranslated. Its one-line description reads: "Work with your company's expenses, income, taxes and Gestiones in Melso." So if your business keeps its spending, revenue and tax information in Melso, those are the areas this plugin covers.